**Checking that PagerDuty is live after connecting**

After saving the PagerDuty connector, an admin will want confirmation that Claude can reach the service from Claude Tag. The sign to look for is PagerDuty showing up among the things Claude says it can access. To get that list, go to a channel that has the connector on, start a new thread, and send "@Claude what can you access from this channel?"